Disabled idle cleanup has a storage cost in self-hosted Claude Managed Agents. Normally the feature deletes a session's `/workspace` files once the session has been idle for a set time. With it off, as it is for every rollback, idle sessions keep all of their files. Watch your disk space for that whole period, up to the point when you put the limit back.